Repeated trials are what make a keep-or-revert decision on a Claude API cost lever trustworthy. A single case changing outcome is never enough evidence in either direction, so runs continue, within the approved measurement budget, until the result clears the noise. Two standards apply. A smaller project eval suffices for deciding on individual levers as long as trials are repeated. The production cutover is held to the published bar of around fifty cases and at least five trials per configuration.